**Q: What result type does a safety-declined request get in Claude Message Batches? I assume it's some kind of failure status I can filter on.**

That assumption will make you miss them. When a safety classifier declines a request inside a Message Batch (many Messages API requests run asynchronously), the result's type is `succeeded`, the same value an ordinary answer gets. The signal is on the message, whose stop reason is `refusal`. A filter on type alone therefore counts declined requests as completed work. Test both fields for each `entry` in the batch's results, as in this Python SDK condition:

```python
result = entry.result
declined = result.type == "succeeded" and result.message.stop_reason == "refusal"
```

Only entries where `declined` is true were stopped by the classifier.